Checking metrics from the Google Analytics 4 (GA4) BigQuery export against what the GA4 interface or the Data API shows is a comparison task, and it can be done without altering how the export is configured. The Claude marketplace plugin Google Analytics Skills – Automations.app has a skill scoped to this read-only work: it plans aggregate export queries and afterward reconciles the metrics. The skill's name is `ga4-bigquery-reconciliation`.